# Project plan: three milestones for adopting MCP tunnels

A team wants Claude to call its private inventory MCP server. MCP tunnels on Claude Platform are in research preview, so the plan assumes access has been granted.

## Milestone 1: prove the tunnel with the sample server

Run the quickstart's Docker Compose stack, which uses manually provisioned credentials and is the quickest route to a local test. In the Claude Console's **Create session** flow, open the **Agent** dropdown, pick **Create new agent** and type a name. The model field arrives prefilled and should stay as it is. Attach the tunnel's sample server to the agent.

*Exit condition:* the prompt "Use the hello tool to greet tunnel." yields a tool call and then the result of that call. This verifies the tunnel end to end.

## Milestone 2: route to the inventory server

The order of work is fixed. First make the server reachable, either as a service in `docker-compose.yaml` or as a container on the same Docker network. Next give it an entry under `routes` in `config/mcp-proxy.yaml`, the proxy's config. Last, restart the proxy container:

```bash
docker compose restart mcp-proxy
```

## Milestone 3: choose a production deployment

| Target | Deployment | Characteristics |
|---|---|---|
| Kubernetes | Deploy with Helm | Automatic credential management |
| One host | Deploy with Docker Compose | Hardened, with programmatic access optional |

The team runs a Kubernetes cluster, so it selects Helm.